**How do I confirm a role change went through after updating a Claude workspace member in code?**

Read the object that comes back. In the Admin API, a member's role is set with the `workspace_role` parameter, which takes values such as `workspace_developer` and `workspace_admin`. An update returns an object carrying `user_id` and `workspace_role`. In the Anthropic Python SDK:

```python
import anthropic

client = anthropic.Anthropic()

member = client.organization.workspaces.members.update(
    "user_01WxYzAbCdEfGhJkMnPqRsTu",
    workspace_id="wrkspc_01JwQvzr7rXLA5AGx3HKfFUJ",
    workspace_role="workspace_admin",
)
print(f"{member.user_id} is now {member.workspace_role}")
```

Adding a member with `members.add` returns those same two fields, and the object from `members.remove` has `user_id`. All three calls need Admin API credentials, for example an `org:admin` access token in `ANTHROPIC_AUTH_TOKEN` with `ANTHROPIC_API_KEY` unset.